# One configuration table for six deployment targets of Claude Sonnet 5.6

An application that ships to several clouds often keeps its model IDs in one lookup table. For Claude Sonnet 5.6, a Python version of that table has six rows and only two distinct values:

```python
SONNET_5_6_IDS = {
    "claude_api": "claude-sonnet-5-6",
    "bedrock_runtime": "global.anthropic.claude-sonnet-5-6",
    "claude_platform_on_aws": "claude-sonnet-5-6",
    "google_cloud_anthropic_managed": "claude-sonnet-5-6",
    "google_cloud_google_managed": "claude-sonnet-5-6",
    "microsoft_foundry": "claude-sonnet-5-6",
}
```

The keys are the application's own labels, and the values are the real IDs.

**No second table for aliases.** `claude-sonnet-5-6` is a fixed ID. It carries no date at the end, and no separate alias exists for it, so one entry per platform is complete.

**Two AWS rows that differ.** Claude Platform on AWS takes the plain ID, exactly as the Claude API, Microsoft Foundry and both variants of Claude Models on Google Cloud do. Amazon Bedrock alone needs the longer string.

**What the Bedrock string decides.** Its first segment, `global`, permits AWS to route requests worldwide. Holding requests inside a single geography takes that geography's prefix instead. Look up which prefixes Claude Sonnet 5.6 takes before filling in such a row, since the one used with an older model might not be accepted.

**What the Foundry string doesn't decide.** On Microsoft Foundry, the place where prompts are processed comes from the hosting option, which is chosen while deploying the model with **Custom settings**. The preselected option, **Hosted on Azure**, leaves some features unsupported, and some Azure subscriptions can't use it at all. That choice belongs in the deployment notes, because the ID table can't show it.